The `_upgraded` and `_restored` suffixes tell apart the two databases in a self-hosted Claude Managed Agents restore. A backup is first loaded into `<database>_restored`. Two renames then swap the pair: the database you were running becomes `<database>_upgraded`, and the restored copy takes the plain name `<database>`. Because the server finds the restored data under the name it already uses, your connection settings keep working without edits. The `_upgraded` database is not deleted by the swap and remains on disk.